**Does the Compliance API stream Claude Code transcripts to us, or do we fetch them? How is that different from OpenTelemetry?**

You fetch them. For Claude Enterprise organizations, the Compliance API has local session endpoints (sessions on users' machines) and remote session endpoints (sessions in the cloud). Both are pull-based: you query and export over HTTPS, Anthropic hosts the infrastructure, and your existing Compliance Access Key works.

OpenTelemetry logging, available for Cowork and Claude Code, goes in the other direction. It pushes data as a stream to your OTLP collector. An admin has to configure the OTLP endpoint and the content-capture settings, and your team operates both the collector and the storage behind it.